Building an agent that defaults to parallel subagent work for a whole session takes no special Claude API parameter, because existing features cover it. Requests carry a documented effort value; a system message sent partway through the conversation (available only on supporting models and platforms) announces that the behavior is active; and the orchestration tool's description says that workflows are pre-approved for as long as that announcement holds. Anthropic calls the combination of those three parts an orchestration mode, and it exists only in the developer's own code and prompts.